**Ask or apply: two routes to eligibility**

Before relying on zero data retention with Claude Opus 5.6, find out whom to contact. If you run a platform serving your own customers, reach Claude through a cloud provider, or have an Anthropic account team, ask the account team. With no account team, submit an application in the Verification Portal, a step you skip if you already qualify for Enterprise Frontier Safeguards (EFS). The check is needed because an existing legacy zero data retention (Legacy ZDR) arrangement may not cover this model. It doesn't apply to EFS requests or to apps using App Attest.